Tomasz keeps the vendor spreadsheet for a small architecture practice that uses Claude for Work. One column in his template is labelled "contractual clauses," and he was unsure whether to chase Anthropic for an extra document to fill it in.

Anthropic's Data Processing Addendum, abbreviated DPA, comes with Standard Contractual Clauses, abbreviated SCCs. The DPA with its SCCs is automatically incorporated into Anthropic's Commercial Terms of Service. Tomasz can therefore record that the SCCs accompany the DPA and that both are built into the commercial terms, which his practice accepts as a customer of a commercial product like Claude for Work. Accepting those terms also accepts the DPA. His entry would differ for Claude used through a third-party platform or service provider, because that platform's own terms of service govern such use.